The limit reset in Claude's Holiday 2026 usage promotion clears a user's five-hour usage and weekly usage, and Fable usage is included in what gets cleared. The usual reset times don't change as a result. The reset works once, belongs to plans started and seats added before December 21, 2026 at 10am PT, and has to be used by December 24, 2026 at 11:59pm PT.